An engineer building a recipe-publishing site has an agent that tags new submissions through a content MCP server. He has registered everything and wants evidence that calls succeed and are attributed to the right agent.

His setup uses a `wag` credential, the vault credential type for workload authorization grants. This Claude Managed Agents feature, in beta and available by request, gives an agent MCP access under its own identity. Testing it takes a live session:

1. He sends the session a message that can only be handled with one of the server's tools, such as tagging a recipe. When the call needs approval, he confirms the tool call.
2. He reads the session's events and finds an `agent.mcp_tool_result` event containing the tool's output.
3. Where the MCP server offers logs or a dashboard, he checks that the call is listed under the agent he expected.